When choosing a credential for a job that pulls Security posture results (an organization's evaluated security controls) from Claude Platform's Compliance API, confirm its reach and its scope. The organization in the request must be one that the credential covers, and `read:org_audit` or `read:compliance_org_data` must be among its scopes. The credential type is the Compliance Access Key, passed in `x-api-key`:

```bash
curl --fail-with-body -sS \
  "https://api.anthropic.com/v1/compliance/organizations/91012d09-e48b-438e-a489-1bebfd8fa6f9/security_posture" \
  -H "x-api-key: $ANTHROPIC_COMPLIANCE_ACCESS_KEY" \
  -H "anthropic-version: 2026-10-21"
```